A freelance marketplace uses an agent to draft project proposals and wants a record of what each job has consumed, both live on a dashboard and later in reports. The developer has started tallying tokens by hand in a separate table.

Claude Managed Agents (beta) provides this as the `session.usage` event, a snapshot of the session's cumulative usage and tracked list cost (consumption priced at public list rates). Each one carries:

* the session's token totals
* `list_cost`
* `active_seconds`, the running time
* `server_tool_use` request counts
* the session's `budget`, when it has one

The event shows up in the session stream, which suits the dashboard, and in the events list, which suits later reports. Because the figures are cumulative, the dashboard can replace its numbers with each new snapshot. Adding snapshots together would count the same usage repeatedly.